# Code review: a Claude Code plugin for a database team

The pull request under review adds a Claude Code plugin with a helper program, a plugin command and a companion MCP (Model Context Protocol) server. The helper sits at this path in the plugin:

```
bin/check-migrations
```

**Comment 1, on calling the helper.** The draft tells Claude to run the helper by its full path. Claude Code 2.1.91 (April 2, 2026) allowed plugins to ship executables under `bin/` and invoke them as bare commands from the Bash tool. On that version the instruction can be shortened:

```bash
check-migrations
```

**Comment 2, on inline shell execution.** The plugin command depends on running shell inline. The 2.1.91 release also added `disableSkillShellExecution`, a setting that disabled inline shell execution in plugin commands, skills and custom slash commands. Please note in the README that this part of the command does not run where the setting is in force.

**Comment 3, on the schema tool.** The MCP server returns a full database schema, which is a large result. Version 2.1.91 added an override for MCP tool result persistence through this annotation:

```
_meta["anthropic/maxResultSizeChars"]
```

It accepted values up to 500K and let larger results, database schemas among them, pass through without truncation. Add it, and stay within the 500K ceiling.

**Comment 4, on offline machines.** Some users of this plugin work without a network. Mention the `CLAUDE_CODE_PLUGIN_KEEP_MARKETPLACE_ON_FAILURE` environment variable, added in Claude Code 2.1.90 (April 1, 2026). It kept the existing plugin marketplace cache when `git pull` failed, which was described as useful in offline environments.